Two colleagues working on a fitness-coaching app disagree in a pull request. Both run the same Claude model through Amazon, yet one has a model string that begins with `anthropic.` and the other has one that begins with `global.`. Each thinks the other made a typo.

Both strings are valid IDs for Claude Opus 4.8, and each belongs to a different Amazon Bedrock option:

| Platform | Model ID |
| :---- | :---- |
| Amazon Bedrock | `anthropic.claude-opus-4-8` |
| Amazon Bedrock (bedrock-runtime) | `global.anthropic.claude-opus-4-8` |

The fix is to check which of the two the app's workout-plan service calls and to use the matching ID. If it goes through bedrock-runtime, the value is `global.anthropic.claude-opus-4-8`. Otherwise, on Amazon Bedrock, it is `anthropic.claude-opus-4-8`. Neither is the plain `claude-opus-4-8`, which is the ID on the Claude API and on Claude Platform on AWS.